Months after the fact, a relationship manager learned that a client had changed jobs and bought a house. Their meetings had stayed on investment returns, and he wants a reliable way to ask about the rest of a client's life.

The meeting agenda produced by the `client-review` skill reserves 5-10 minutes for planning updates. The skill is part of the `meeting-prep-agent` plugin in Anthropic's `anthropics/financial-services` GitHub repository, and it has Claude include four topics in this slot:

- life changes: job, health, family, home, education
- whether income needs are changing
- tax situation updates
- estate planning updates

Both the new job and the house purchase fall under the first topic, so the agenda would have prompted him to ask. Planning updates come fourth of the five agenda parts, after the allocation review and just before action items.